Guests at a hotel text a concierge bot questions like "When does breakfast end?" and wait longer than the front desk would like. The developer has rewritten the system prompt three times, each version begging Claude Fable 5.2 to skip the reasoning.

Wording is the wrong control. Adaptive thinking is always on for Claude Fable 5.2, and the effort parameter sets how deep it goes. The API default is `high`, and at `high` and above the model thinks before almost every reply. In Anthropic's testing, a prompt line asking for less thinking didn't stop Claude Fable 5.2 from thinking at `medium` effort and above.

When easy requests take too long or cost too much, send those turns with a lower effort level. The five levels are `low`, `medium`, `high`, `xhigh`, and `max`. The breakfast question can run lower while trip planning stays at `high`.